**Do I have to hand-write the logic that stitches Managed Agents preview deltas together, or does an SDK do it?**

It depends on your language. The Python, TypeScript and Go SDKs ship an accumulator helper implementing the accumulate-and-reconcile pattern for Claude Managed Agents live previews, the incremental assistant text enabled with `event_deltas[]`.

With any other SDK, you apply the pattern yourself to the generated event types. Keep a buffer keyed by `(event_id, index)`, create an entry on `event_start`, and append `delta.content.text` on each `event_delta`. Discard the buffer when the buffered `agent.message` with the matching `id` arrives, and show that message's content. Close anything still open on `span.model_request_end`. Helper or not, use one accumulator per stream connection.